Background execution in Anthropic's example loop for async tools comes from how the program answers Claude, and the tool declaration plays no part in switching it on. The loop launches the slow job itself and returns a `tool_result` block with `"status": "running"` through the Messages API. A search of the tool's definition for an async marker turns up only the description, "Run the test suite of one package. A run takes minutes." The tool handled this way is `run_tests`.